Semantic versioning comparison is what an MCP Registry aggregator, a service that collects server listings from the registry, SHOULD use when both versions of an MCP server being compared are valid semantic versions. Under those rules a prerelease sorts before its regular release, so `1.2.3-1` comes before `1.2.3`. This recommendation is listed second, after the rule that a version marked "latest" is treated as later. The MCP Registry is currently in preview, which means breaking changes or data resets may occur before general availability.